The tax-season-organizer skill in Anthropic's Small Business plugin covers the case of an estimated-tax due date that has already passed unpaid. Claude is told to name that date and put the catch-up amount on its own line, apart from the next payment. Penalty and interest go to the accountant: Claude flags that they apply and never estimates them. If no quarters are left, the amount is due with the return.